To drive existing Claude Managed Agents from Claude Desktop, Claude Code, or claude.ai, a developer can expose the Sessions API over MCP. Nine tools cover listing a workspace's agents, starting sessions and relaying messages: eight correspond directly to endpoints, while `wait_for_idle` collapses the event stream into a single request and response. By default the HTTP entrypoint listens on loopback, and the agents reachable by someone holding a bearer token are restricted through `ALLOWED_AGENT_IDS`. This server, which makes no agents itself, is the `mcp-server-typescript/` quickstart in claude-quickstarts.